**Fable and Mythos support for thinking in a tool loop**

*We have a project on `claude-mythos-preview` and another on a Fable model. Before I build an agent that reasons between tool calls for either one, are these families covered?*

Both families appear among the supported models in Anthropic's Claude API tutorial on thinking across tool calls, and `claude-mythos-preview` is named explicitly. There are three Fable entries: `claude-fable-5-2`, `claude-fable-5-1` and `claude-fable-5`. Mythos has four: `claude-mythos-5-2`, `claude-mythos-5-1`, `claude-mythos-5` and `claude-mythos-preview`. Compare your Fable model's ID against those three. The tutorial's sample code, a small inventory agent with one lookup tool, uses `claude-opus-5-6`, and its list covers Opus, Sonnet and Haiku models as well.